**Q: We run both a voice line and a chat agent on the Claude API. Should we put the same effort into shrinking the prompt for each?**

Probably not. Trimming input can be a significant lever for a near-real-time product judged on time to first token (TTFT), the wait before any response appears. A Claude Cookbook test published November 2, 2026 found that uncached input added roughly a quarter of a second per 100,000 tokens on Opus 5.5, Sonnet 5.5 and Haiku 5.5. Its example phone line had a 0.70-second p90 TTFT on Opus 5.5 at medium effort, so that added time was a large share of the wait. Its chat agent took 6.1 seconds per task at p50 on the same setup, mostly spent writing output, so input length was a small part. Start with the voice prompt.